# Versions, deletes, and expiry in an EFS bucket on Amazon S3

Versioning is on in the bucket that Anthropic's setup file creates for customer-owned storage, a feature of Enterprise Frontier Safeguards (EFS, in beta), while S3 Object Lock stays off. Protection against removal comes from the bucket policy, which denies permanent deletes of object versions under `slab/`. The same setup blocks public access, disables ACLs with `BucketOwnerEnforced`, and refuses any request made without TLS.

Versions don't pile up forever, because lifecycle rules clear them on schedules that differ by content. Old versions under `slab/` and `media/` are deleted after 3 days. Transcripts and Safety Case summaries expire at 28 days, and their earlier versions go 3 days later. Every other Safety Case file, your team's responses among them, lasts 2,555 days, roughly 7 years, and an earlier version of such a file is kept for 2,555 days counted from when it stopped being current.

Other rules handle debris. An incomplete multipart upload is stopped after 7 days, and leftover delete markers are removed.

S3 Inventory, Amazon's scheduled listing of bucket contents, reports daily on `slab/` and `media/` and writes the results under `inventory/` in the same bucket. A second pair of reports covers those two prefixes beneath `safeguards-data/` and lands in `safeguards-data/inventory/`. The bucket policy lets Amazon S3 deliver these reports, and a lifecycle rule expires them after 14 days.